`strict: true` on a tool enables strict tool use, one of the two structured outputs features on Claude Platform. It guarantees schema validation on tool names and inputs, which makes it the right choice when invalid tool inputs break an application. The other feature, JSON outputs (`output_config.format`), does not do this job: it sets the format of Claude's response, and its schema does not apply to tool calls.